**Looking up fallback targets programmatically**

To find out which models may take over after a given Claude model refuses, query the Models API on `beta/models` and include a `server-side-fallback` beta. If the list is missing, check the betas: a `fallback-credit` beta by itself doesn't produce it. The lookup works on three platforms, namely Claude Platform on AWS, Claude Models on Google Cloud (Anthropic managed) and the Claude API. The permitted fallback models come back in `beta_model_info.allowed_fallback_models`.